To find out whether a place is open on Sunday without dialing personally, a user can tell Claude, "Call this number and ask if they are open on Sunday." Claude then returns two things, a transcript and a recording. The call goes out from a number on the user's own account with the voice AI platform behind it, and it depends on having connected that platform's marketplace plugin, Speko.